**Q: I worry about an AI guessing at real estate finance numbers. What does Trepp say changes when the AI has TreppMCP, and where do the figures come from?**

According to Trepp, an AI that uses the TreppMCP connector does not have to approximate. The listing on the Claude marketplace puts it this way: "Rather than approximating, your AI responds with sourced, institutional-grade facts and reasoning grounded in datasets Trepp independently sources and maintains." The origin of the figures is therefore Trepp's own datasets, which Trepp says it sources independently and also maintains. The claim covers both the facts and the reasoning in a response, and it is Trepp's description of its own product.